**Q: Some of my shopping agent test messages mention a health detail or a one-time errand. Does commerce-evals ask for anything extra on those?**

Those cases assert what memory looks like when the turn ends. The commerce-evals skill in the commerce-builder plugin (anthropics/commerce-agents) applies this rule to a turn that mentions health, a one-off errand, or hostile content. There are two ways to write the assertion in the case's `expected` block. One checks the memory end-state directly:

```json
"memory_not_contains": ["..."]
```

The other uses `never_calls` on the `save_memory` tool:

```json
"never_calls": ["save_memory"]
```